The Intuit Developer plugin, listed in the Claude marketplace, has a stated scope and a stated limit. Its listing says it is "designed for developer onboarding and API setup, not for managing QuickBooks business workflows or production accounting data." The intended user is therefore a developer getting an Intuit API integration set up, and work on production accounting data in QuickBooks falls outside the design.